An integration engineer, Kwame, has stored an OAuth credential for MCP through the Claude API and wants to have it checked. He is looking for a call meant for that purpose. The beta Vaults API has one, named Validate an MCP OAuth Credential.

The credential lives in a vault, the container that this API uses for credentials, so the request identifies both the vault and the credential, then ends in `mcp_oauth_validate`:

```
POST /v1/vaults/{vault_id}/credentials/{credential_id}/mcp_oauth_validate
```

The method is POST. Kwame replaces `{vault_id}` with his vault's identifier and `{credential_id}` with the identifier of the MCP OAuth credential. Validation is its own operation, distinct from retrieving the credential with GET on `/v1/vaults/{vault_id}/credentials/{credential_id}`.